**The API accepted my threaded request with the `compact-2026-09-04` header on it. That proves compaction on demand works with message threads, right?**

It shows only that the header is allowed. Message threads on the Claude API (beta header `message-threads-2026-08-12`) let you send the `compact-2026-09-04` beta header, but compaction on demand remains unsupported there. The rejection comes once the request uses the feature. A request that includes `thread` returns a 400 error in two situations: it sets the `compaction` parameter, or it sends a `compaction` block that has a `signature`. Only compaction on demand adds a `signature`, so a signed block always comes from that feature.